**Q: So far I've only hooked up one tool. My understanding is that business-pulse will still give me something, just a thinner report. Have I got that right?**

You have. The business-pulse skill in Anthropic's small-business plugin tells Claude to try every available connector (a link to an outside tool such as QuickBooks or HubSpot) and to scope the report to whatever is connected. One connector gives a partial pulse, and the full stack gives the full picture. You also shouldn't have to go digging for figures in a tool you have connected, because the skill's instruction to Claude reads: "Do the work — don't ask the user to help find the data."